**Why commit access matters for Managed Agents 0.20.0 sessions**

Commit access to a repository becomes a way to influence agents once self-hosted Claude Managed Agents runs 0.20.0. If your sessions use Git repositories, review the people who are able to commit to them as part of upgrading from 0.18.0 or earlier. The reason is that this release tells agents to follow skills stored in the repository itself, in its `.claude/skills` directory.